To find out who belongs to a particular Workspace in an organization, a developer sends a GET request to the Claude API path that ends in `/members` under that Workspace's ID. Written out in full, the route is `/v1/organizations/workspaces/{workspace_id}/members`. The Claude API reference calls this operation List Workspace Members and groups it with the beta organization endpoints.